**`"ttl": "1h"`: the one-hour prompt cache**

`"ttl": "1h"`, added to `cache_control` in a Messages API request, replaces the five-minute prompt cache with a one-hour cache. It suits apps whose users often take more than five minutes between messages. The longer lifetime has a price: writing to the one-hour cache costs twice as much as normal input. It therefore saves money only when at least two later requests read the cached text. With automatic caching in the Python SDK, the argument to `messages.create()` becomes:

```python
cache_control={"type": "ephemeral", "ttl": "1h"}
```